**I'm reconciling Files API storage usage. When a reference document gets mounted into a Claude Managed Agents session, should I count it twice?**

No. Mounting a file in Claude Managed Agents (beta) does create something new: a fresh `file_id` that references the instance of the file inside that session. Those session copies, however, do not count against your Files API storage limits.

For your bookkeeping, expect two IDs for the same document: the one that your upload returned and the newly created one for the session's instance. The field is `file_id` in Python, `fileId` in Java, `fileID` in PHP, and `FileID` in C# and Go.